# Incident review: a stranger's traffic on our bill

**Background.** A language-tutoring iPhone app used Claude for Foundation Models, the beta Swift package that plugs Claude into Apple's Foundation Models framework on the iOS 27, macOS 27, visionOS 27 and watchOS 27 betas. A build reached users with this line in it:

```swift
ClaudeLanguageModel(name: .sonnet5, auth: .apiKey("YOUR_API_KEY"))
```

**Cause.** The `.apiKey` mode takes a Developer API key scoped to one workspace and is meant only for development. A key inside a distributed binary can be pulled out by anyone, and the requests made with it are charged to the owner's account. The mode should have been swapped for App Attest or a proxy before release.

**Fix.** The team already ran a back end, so it chose `.proxied`:

```swift
ClaudeLanguageModel(
  name: .sonnet5,
  auth: .proxied(headers: ["X-App-Token": "..."]),
  baseURL: URL(string: "https://api.example.com/claude")!
)
```

The app now holds no Claude credential. It sends ordinary Messages API requests to the relay named by `baseURL`, which is an argument of its own beside `auth:`. The relay checks `X-App-Token`, because everything in `headers` travels with each request so that the proxy can authorize its caller; a relay with no such check would get `.proxied(headers: [:])`. It then attaches `Authorization: Bearer <credential>`, using a Workload Identity Federation access token or a Developer API key, and passes the request on to `https://api.anthropic.com`.

**Follow-up.** Client logging now separates failure types. Failed authentication appears as `ClaudeError.missingCredential`, or as `ClaudeError.attestationFailed` in an app that uses App Attest. A relay slow enough to push a request past the configured timeout produces `LanguageModelError.timeout`. Permission and invalid request errors have no public type, so a general `catch` records their `localizedDescription`, which holds the API's message.